The "Think more ambitiously" exercise in the Claude Academy course AI Fluency for Scientists (beta) supplies this prompt for the learner's course chat with Claude:

```
Pick one of my experiments from my folder and walk me through how I can think more ambitiously here.

Give me three versions, each ambitious in a different way:
- Altitude: what outcome is this really for, and what would going after that outcome directly look like?
- Depth: what would the most thorough version look like, done as the best person in the world would do it?
- Range: which other fields' methods would change what's possible here?
```

Claude chooses the experiment from the learner's folder.